**What `top_p` should I use for Claude Mythos Preview from an OpenAI client? Would 1 count as "off"?**

Send no `top_p` at all. A value of 1 fails, because Claude Mythos Preview and Claude 4.7 and later models accept only `0.99`, which is the default, and return a 400 error for every other number. Since the sole accepted value is already the default, omitting the field is the recommended move.

Claude's OpenAI SDK compatibility layer doesn't ignore `top_p`; it passes the value through to the model. There is a second trap to check for as well: a request carrying both `top_p` and `temperature` returns a 400 error too, so make sure your client code isn't adding the pair.